**How many steps stand between me and a working Claude Opus 5.6 with data sharing on Agent Platform?**

Three, on Claude Models on Google Cloud (Google managed). Know first that data sharing lets Anthropic access your prompts to Claude Opus 5.6 and its responses. If you need zero data retention, leave it off and contact your Google Cloud or Anthropic account team.

1. Consent to the Advanced AI Safety Addendum for your project in Model Garden.
2. Open the Claude Opus 5.6 model card, click **Enable**, answer the questions, and accept the terms.
3. Send a `setPublisherModelConfig` request for each location you use.

A private offer changes step 2. You accept the offer in Cloud Marketplace instead, then enable the model's location with the `enableModel` API.